Closing a laptop does not stop a task that Claude is carrying out, and the user can return to it from web, desktop, or mobile. The reason is that agentic work happens in an Anthropic-managed cloud environment. This is how the unified Claude experience works, which joins chat and Cowork and became generally available for Claude Enterprise plans on October 23, 2026.